**I was browsing Claude's marketplace and saw the EasyGerber plugin. I assumed it's just a single link to their website and nothing more. Is that right?**

Not quite. The EasyGerber plugin for Claude, which covers AI PCB (printed circuit board) design, layout, and routing, includes two components. One is a connector named Easygerber, and it connects to www.easygerber.com. The other is a separate component named easygerber, written all in lowercase, which is for working with EasyGerber circuit boards. Because the two names differ only in capitalization, they are easy to mistake for one item, but the marketplace listing shows them as two entries under "What's included".